**Moving Claude Desktop from a cloud provider to Claude Enterprise: an overview**

An organization that runs Claude Desktop through a cloud provider, Amazon Bedrock for example, can move to Claude Enterprise and keep each user's local chats, sessions, projects, tasks, and skills. IT changes the configuration first. Each person's work then migrates when they sign in to Claude Enterprise on the same computer.

The old installation goes by two names. The app running on the cloud provider is called Claude (third-party). Once the move has happened, Claude Desktop's own messages refer to it as `your other Claude setup`.

The administrator picks one of two options. Either everyone moves to Claude Enterprise, or each user can switch between the cloud provider and Claude Enterprise at sign-in.

The project runs in five stages:

1. Check what is migrated and which security controls stop applying. Controls from the cloud provider don't apply in Claude Enterprise.
2. Prepare the computers and the organization's settings.
3. Change the configuration, beginning with a few computers.
4. Send users the steps they need to follow.
5. Check that each computer has finished migrating.

Two properties hold throughout. The migration never changes or deletes the Claude (third-party) data, so the earlier data is left as it was. It also doesn't start by itself: nothing migrates until the administrator turns the migration on.